**Do I store the bare token or the full header for a bearer secret reference?**

*I picked the Bearer credential type on claude.ai, so I figured the file on my self-hosted Agent Proxy only needs the raw token. Is that enough?*

It isn't. A secret reference keeps a credential's value on the proxy's side, and for a bearer token that stored value is the whole header value. It has to begin with `Bearer ` (including the space), followed by the token. This VM command writes it that way, with the token in `TOKEN` and a temp file path in `TMP`:

```bash
printf 'Bearer %s' "$TOKEN" > "$TMP"
```

The Kubernetes setup uses the same `printf 'Bearer %s' "$TOKEN"` and pipes the result to `kubectl`. If a test request from a session returns 401, the `Bearer ` prefix is one thing to check.